A platform engineer at a large manufacturer has a nightly job that reads employees' asks for Claude integrations. One night it fails, his retry loop fires again and again, and every attempt ends the same way.

The failure is `too_many_connector_requests`, an error in the beta Connector Requests API on the Claude platform, which handles members' requests for directory connectors. It comes with HTTP status 400 and details of type `BetaTooManyConnectorRequestsErrorDetails`:

```
error_code: "too_many_connector_requests"
```

The code means that there are more connector requests than the endpoint can read in one call, and retrying will not help. The limit concerns how many connector requests the call would have to read, so he should take this code out of his retry logic. The error message says which filter, if any, narrows the call, so his job should log that message for him to read.